**`access_denied` from auth.claude.com: pass it straight back?**

*My sign-in request to `auth.claude.com` returned `access_denied` during connector sign-up. I figured I should forward the error to Claude immediately and drop the saved request.*

Don't forward it yet. In connector sign-up with Claude, a beta feature, your sign-in request sits inside Claude's request, the authorization request that Claude sent to your server. When the inner request comes back with `access_denied`, keep Claude's request and display your login page, including a way to cancel. From there the person can still log in another way and reach your permission screen. If they choose to cancel, that is when you redirect to the `redirect_uri` from Claude's request, with Claude's `state` and `error=access_denied`.